**`api_error` and `overloaded_error` side by side**

`api_error` and `overloaded_error` are the error types behind the 500 and 529 statuses of Claude Managed Agents (beta) endpoints. `api_error` goes with HTTP 500 and reports that an internal server error occurred. `overloaded_error` goes with HTTP 529 and reports that the service is temporarily overloaded, in which case the request should be retried with backoff. Both names appear in the inner `error.type` of the response body.